The source identity is a value on each AWS CloudTrail record of Anthropic assuming one of your IAM roles for customer-owned storage on Amazon S3. Customer-owned storage is used with Enterprise Frontier Safeguards (EFS), which is in beta. The source identity names the kind of work Anthropic is doing. It isn't limited to the record of the role assumption: every later call in the same session carries that source identity as well.